**A short glossary for streaming Claude Managed Agents sessions in PHP**

These terms cover what a PHP client meets when it follows a Managed Agents session live. The calls sit in the SDK's beta namespace, `$client->beta`.

**Session event stream.** A live feed of server-sent events (SSE) that reports what a session is doing. The method that opens it is `$client->beta->sessions->events->streamStream()`, and the session ID is its first argument.

**Transporter.** The HTTP client that carries a request, selected per call with the `transporter` request option. `streamStream()` must receive a streaming one, otherwise the call never returns:

```php
$streamingClient = new GuzzleHttp\Client(['stream' => true]);

$stream = $client->beta->sessions->events->streamStream(
    $session->id,
    requestOptions: ['transporter' => $streamingClient],
);
```

**Stream-first.** The rule that the stream is opened before a `user.message` event is sent. A stream carries only what happens after it opens, so `streamStream()` precedes `events->send()` in the script.

**Evaluated permission.** The property `$event->evaluatedPermission` on a tool-use event. When it equals `'ask'`, the call is paused and the session is waiting for the client to decide. A client inspects it on two event types, `agent.tool_use` and `agent.mcp_tool_use`.

**`always_ask`.** A permission policy under which tool calls pause for the client's decision, with an evaluated permission of `ask`.

**`auto`.** A permission policy that can also end in a pause. If it reaches no determination about a call, that call is marked `ask` exactly as it would be under `always_ask`. Choosing `auto` therefore still leaves the client responsible for answering paused calls.

**`requires_action`.** A stop reason type on a `session.status_idle` event, read from `$event->stopReason->type`. It signals that the session is waiting on the client and that the client should continue streaming.